**When should the activity indicator turn on?**

Switch a workflow run's indicator to "running" when the run's work begins, and again whenever it picks up after a budget pause. Creation alone is too early, since work can start a while after `workflow_run.created`. In the Claude Managed Agents beta, where a workflow run is one execution of an agent-written multi-agent program, both moments are signaled by `workflow_run.status_running`. One gap remains: a run that resumes following an interrupt might do so without this event.